# Worked example: evaluating a Claude app that summarizes reports

A team runs a Claude-powered service that reads a PDF report, produces a summary, saves it to a database and emails it. They build an eval with the claude-api skill's build-eval workflow and have its full report viewer, `build-report.mjs`, available.

**Choosing the invocation.** The runner, which sends each case through the app, should stay as close to production as is safe over N consecutive runs. Three routes are on offer: calling the real entry point directly, hitting the prod endpoint with test or mock user IDs, or using a thin test-mode wrapper. Calling the entry point as is would send email on every case. The team picks the wrapper, mocks the DB write and the outbound email, and leaves all other code real.

**Recording the input.** Each case's PDF goes on its row in `results.jsonl`:

```json
"attachments": [{"kind":"pdf","ref":"baseline/inputs/case_3.pdf","alt":"source doc"}]
```

In the full viewer this document sits above the first user turn of the transcript.

**What reviewers see.** The `pdf` opens in the browser's native viewer. Other kinds get their own treatment: `image` and `svg` appear inline, `html` runs in a sandboxed scrollable iframe, `json` and `text` are shown in a `<pre>`, and any other `file`, such as docx or pptx, becomes a download chip. Each has a Hide/Show toggle.

**Effect of file size.** Suppose `case_3.pdf` is 400 KB and another case's PDF is 9 MB. The first falls under the roughly 2 MB threshold and is inlined into the report. The second stays a download link.

**Handing over.** Reviewers receive the generated `report.html`. They are not given the raw JSON, and nobody writes an HTML index by hand.